The code execution tool on the Claude API added support for version `code_execution_20260521` on June 11, 2026, with no beta header required. What the version changed was the tool description: it disclosed the execution time limit of 90 seconds per cell. With the limit stated there, Claude can budget long-running cells.

```
code_execution_20260521
```